A marathon-training app runs its plan-writing assistant on `claude-opus-5-6`, with model requests fixed to the `"us"` geography. The developer wants deeper work on each plan and drafts a change containing just the model name and a higher level.

Sent as drafted, that change would undo the geography setting. In Claude Managed Agents, a `model` object supplied to `POST /v1/agents/{id}` replaces the fields of the stored object, and `effort` is the sole exception. The setting at risk is `inference_geo`, the pin that decides which geography serves the agent's model requests. Leaving it out of the object clears the pin, and requests then follow the workspace's default geo.

The safe body repeats the pin, nested inside `model`:

```json
{"model": {"id": "claude-opus-5-6", "effort": "xhigh", "inference_geo": "us"}}
```

An update that omits `model` altogether keeps the whole stored object.